A Claude Haiku 5.5 response that holds a `thinking` block and no text can be the result of a tight output limit. The model's thinking tokens are counted against the same cap as the answer, so a low cap can be reached before the text begins. That cap is the Claude API's `max_tokens` parameter. Existing values are still accepted on Claude Haiku 5.5, but small ones carry this risk.